`anthropic_rbac_group_member`, the resource in the public beta Anthropic Terraform provider that manages a User's membership in an RBAC Group, exposes three read-only attributes, each a String. `created_at` is an RFC 3339 timestamp of when the User was added to the RBAC Group. `email` is the email of the User. `id` is the ID of the User.